**Reference: the practice profile sections that `aia-generation` reads**

The `aia-generation` skill writes AI impact assessments within the ai-governance-legal plugin of Anthropic's anthropics/claude-for-legal repository. Its company-specific settings come from one file, the practice profile, at `~/.claude/plugins/config/claude-for-legal/ai-governance-legal/CLAUDE.md`.

**`## Impact assessment house style`** records four things: what triggers an assessment at the company, the structure template extracted from the seed assessment, typical depth, and who signs off. The seed assessment is the reference document read during the plugin's cold-start interview. The skill tells Claude to use its structure whenever it is present, so that new assessments match the team's existing ones, and to fall back on a default if none was captured.

**`## Regulatory footprint`** lists the regimes that the assessment applies. The skill warns that AI legal rules, risk classifications and deployment obligations vary materially by jurisdiction and are moving fast. Current or planned deployment outside the footprint, or a choice-of-law question, means that the analysis may not apply as written, and the remedy is to re-run it or expand the footprint.

**`## Use case registry`** and **`## Governance tiers`** supply the tier definitions and fast-track criteria for the risk track chosen before intake, in place of any hardcoded regime-specific framework.

**`## Matter workspaces`** is off by default for in-house users. When it is on, the skill loads the active matter's `matter.md`, writes outputs to `~/.claude/plugins/config/claude-for-legal/ai-governance-legal/matters/<matter-slug>/`, and tells Claude never to read another matter's files unless `Cross-matter context` is `on`. With no active matter, it asks the user to run `/ai-governance-legal:matter-workspace switch <slug>` or say `practice-level`.